**`org:admin`: the scope for usage reads, kept off the operator account**

`org:admin` is an OAuth scope that covers the whole Admin API. An access token with it, or an Admin API key, is an Admin API credential, which the Usage and Cost Analytics API needs in order to return usage per user profile for Linked billing (Claude Platform OAuth, a Beta Service). The app's operator service account is the wrong caller, since its federation rule grants `workspace:developer` by default. Don't add `org:admin` to that account, given how much the scope covers.